When someone using the Legal Builder Hub plugin says "add a registry" or "edit my config", they are asking to adjust their hub profile. The same holds for "update my profile", "change my [thing]" or simply "customize". In Anthropic's claude-for-legal repository, requests worded like these are the intended triggers for the plugin's `customize` skill, which can also be run directly as `/legal-builder-hub:customize`.